**A lookup tool and a booking tool need different loops**

A read-only lookup can run twice without harm, while a tool that books a meeting room cannot. The difference decides how much code a Claude Managed Agents client with async tools needs, since idle events can list a call repeatedly. For harmless repeats, the published sample loop is sufficient unchanged. For the booking tool, it must be extended with durable records of started calls and their results. The sample in question is "Reference: Custom Tool Loop", found in the Python and TypeScript READMEs.